Every required VC++ runtime DLL, meaning the Microsoft Visual C++ libraries such as `msvcp140.dll` and `vcruntime140.dll`, belongs in the app directory of a deployed Zoom Windows Meeting SDK app. Leaving those libraries out produces a specific failure, and copying the full set in resolves it. The deployment guide in the Zoom plugin for Claude files that failure under "Missing DLL" errors.